When you want information of your own choosing to stay visible at the bottom of Claude Code, you supply a shell script. Claude Code runs that script, feeds it session data as JSON through standard input, and shows the script's printed output in a bar under the conversation. The result is a persistent, at-a-glance view that you control. Claude Code calls this customizable bar the status line.